**Q: I've run on-call rotations for years, so let me check my read. In the On-Call Kit's INC-2005 fixture, nobody got paged because the alerting only watched for failing tests, and skipped tests don't fail. Correct?**

Yes. In INC-2005, a fictional incident thread used as a test fixture in anthropics/oncall-kit, the number of executed tests falls after a skip-filter change over-matches, and no alert or page fires. Dan Kovac asks, "how did we not page on this?" Priya Shah answers: "because nothing *failed*. we alert on failures, not on absence."

The remedy proposed in the thread is to track the executed-test count, the number of tests that actually ran. Priya adds that idea to the wishlist; the thread does not show it being built.